**Schema-shaped JSON on AWS, Google Cloud, or Microsoft**

Teams that reach Claude through AWS have three options that return JSON matching a schema: Amazon Bedrock, Amazon Bedrock (bedrock-runtime), and Claude Platform on AWS. On Google Cloud there are two, since Claude Models on Google Cloud supports it in both the Anthropic managed and the Google managed form. Microsoft Foundry supports it too, as does the Claude API itself. The feature common to all seven is called structured outputs.